An application capturing sound from a Zoom Video SDK session on Windows can receive either one stream holding everyone together or a distinct stream for every participant. The Zoom plugin's Raw Audio Capture example, published in Anthropic's knowledge-work-plugins repository, says the SDK offers these two capture modes. It calls the combined form "Mixed Audio" and the separated form "Per-User Audio".